`meta-ads-audit` is the Meta audit skill in the PaidSync plugin from the Claude marketplace. It is used for a Meta or Facebook Ads audit, for a health check, or when taking over a Meta account. Its checks include account status, the pixel against reported results, attribution windows, structure, delivery and placements.